**Q: Isn't multiagent just "run things in parallel"? My task on Claude Managed Agents isn't very parallel, so I've skipped it.**

Parallelization is one of three patterns that work well in Claude Managed Agents (beta). It means fanning out independent subtasks, such as analyzing separate files, and having the agent synthesize the results. The second is specialization: routing work to agents with domain-focused system prompts and tools, such as a security agent or a documentation agent, so that one agent doesn't carry every capability. The third is escalation: consulting a more capable agent, or an advisor model, for a subset of complex subtasks. Advisor models aren't available on Amazon Bedrock. The best fit is a complex task that spans a variety of surfaces or breaks into several well-scoped tasks serving one overall goal.